**Our Claude Desktop on 3P marketplace is served over HTTPS. Can one entry point at a git repo instead of a zip?**

It can: in an HTTPS-hosted marketplace, a plugin's `source` in `marketplace.json` may be a git repository. Three conditions come with it.

- Claude Desktop clones the repository without a credential, so your perimeter firewall must allow that repository's host.
- Devices running a version before Claude Desktop 20.12914.0 also need Git installed.
- Automatic installation happens only when the plugin's `source` has a full commit SHA in `sha`.

If the repository can't be cloned without a credential, package the plugin as a zip archive served from the same HTTPS origin as `marketplace.json`.